`audit-support` is one of the skills in the Finance plugin for Claude. It supports SOX 404 compliance, meaning Section 404 of the Sarbanes-Oxley Act, by supplying control testing methodology, sample selection and documentation standards. The plugin's listing names situations for using it, among them generating testing workpapers, selecting audit samples and classifying control deficiencies.